An online grocer is piloting a new Claude Code setup with its mobile developers while everyone else stays on a common baseline. The tooling lead wants those configurations applied by a pipeline whenever a pull request merges.

The Claude Code Managed Settings API, in beta, is built for this. With `write:claude_code_managed_settings` on an Enterprise Admin API key, the pipeline can switch between applying managed settings organization-wide or by group, reorder the groups, create, replace, or delete a group's settings, and set, replace, or clear the default settings. With `read:claude_code_managed_settings`, it can read that same choice, the group order, each group's settings, and the defaults for everyone else, so it can show a diff first.

Both scopes act only on the organization in which the key is created. The write scope alone does not cover reads.